On his first morning as a travel vlogger's assistant, Kwame adds a YouTube research plugin to Claude and hits an error. He isn't sure the connection works, which channels are available, or how many credits the account has.

The vidIQ plugin for Claude puts these problems under `vidiq-get-started`. Its marketplace listing gives it five jobs: connect vidIQ MCP (the plugin's connection to vidIQ), check channels and credits, troubleshoot errors, recover jobs, and choose a workflow. It is meant for setup, for connection or capability checks, and for account or job problems.

Kwame's questions all fall within that scope. He can use `vidiq-get-started` to make the connection, check the channels and credits, and troubleshoot the error. If a job later runs into trouble, job recovery belongs to the same component.